A code intelligence plugin is the Claude Code option for symbol lookup in large codebases. With one in place, Claude finds a symbol's definition or its callers through the language server instead of scanning files. It is independent of the other large-codebase settings, such as per-directory CLAUDE.md files and `Read` deny rules, so it can be added alongside them or used alone.